"Known Limitations & Quirks" is a reference file in the Zoom plugin, a partner-built Claude plugin kept in Anthropic's knowledge-work-plugins repository on GitHub. It sits under the plugin's general skill, at `partner-built/zoom-plugin/skills/general/references/known-limitations.md`. The file collects common gotchas and limitations that developers encounter when working with Zoom, grouped by area: recordings, APIs, SDKs, and specific platforms such as iOS, Android and Linux.